To give a dev container both Node.js and the Claude Code CLI, two entries can be listed explicitly under `features` in devcontainer.json, one for each:

```json
"features": {
    "ghcr.io/devcontainers/features/node:1": {},
    "ghcr.io/anthropics/devcontainer-features/claude-code:1": {}
}
```

Listing the Node.js feature is one way to satisfy the Node.js requirement of the second entry. This two-feature arrangement is what the notes for the claude-code feature in anthropics/devcontainer-features recommend for most setups.